**Retry or continue? Two unfinished responses from Claude**

An unfinished response from the Claude Messages API calls either for a retry or for a continuation. Retry, with a larger token limit, when the output was truncated by that limit during tool use. Continue, by sending the response back unchanged in a later request, when the turn was paused while server tools such as web search were in use. The `stop_reason` field identifies the case: it reads `max_tokens` for the truncation and `pause_turn` for the pause.